One million input tokens plus one million output tokens comes to $12 at the base rates of Claude Sonnet 5.6: $2 for the input and $10 for the output. The same volume can be had for half that amount, since a 50% discount on both input and output applies to requests sent to `claude-sonnet-5-6` through the Batch API.